Sofia, an Owner on a Claude Enterprise plan, wants Claude to view Linear issues freely but never create or change them. She selects the Linear connector, Claude's link to that service, opens its Tools tab, and finds nothing to set. The empty tab means that she must connect the service to her own account first.

After that, the Tools tab shows permissions categorized by type, such as read-only tools and write/delete tools. For each category or individual permission, she selects one of three values: Always allow, Always ask (previously called Needs approval), or Blocked. Sofia sets read-only tools to Always allow and write/delete tools to Blocked. These action restrictions are available to Owners on Team and Enterprise plans, apply org-wide, and never exceed a person's permissions in Linear.